A federation rule with the `org:admin` scope is what a pipeline uses to manage organization resources through the Anthropic Terraform provider (`anthropics/anthropic`, beta) on the Claude API. The rule is part of Workload Identity Federation, and two conditions apply. Only the Claude Console can create a rule with this scope, and the rule should target a service account whose `organization_role` is `admin`.